Before Claude can query Datadog from a Claude Tag channel, it needs a credential of its own rather than a person's. Use a service account in Datadog and create both keys under it. One is the API key. The other holds the read scopes and for that reason should be limited to read-only roles; this second key is the Application key. Both values then go into the connect form of the Claude Tag Datadog connector.